**If a worker in /math-proof:siege reports that an approach hits an obstruction, that approach gets crossed off, yes?**

Not under the "Dead ends" rule, which the math-proof plugin's `siege` skill applies to the judge's summary from round ESC_ROUND on. A route counts as dead only through a precise statement that was REFUTED, together with the result file that refuted it, and it is recorded in exactly that form. A single result file that reports an obstruction, a failed search inside one ansatz or one candidate, or a route reaching only part of the goal closes that candidate and leaves the route alive. The judge lists such routes under the open gaps as 'set aside, not refuted', open to re-attack.